**Handling an MCP server's request for user input**

In the middle of a task, an MCP (Model Context Protocol) server may ask for input from the user. A TypeScript application on the Claude Agent SDK can answer such a request in code by registering a hook callback on `Elicitation`. When the user supplies the answer, the application can change or block it before the server gets it back, using `ElicitationResult`. The Python SDK supports neither event.